**`id-token: write`, `actions: read`, and `actions/checkout`**

These three lines each do a specific job in a Claude Code GitHub Action workflow. `id-token: write` is a permission that the Action's default GitHub App authentication requires. `actions: read` is a permission that lets Claude read CI results on pull requests. `actions/checkout` is a step rather than a permission, and it gives Claude a local copy of the repository to work in.

```yaml
permissions:
  id-token: write
  actions: read
steps:
  - uses: actions/checkout@v6
    with:
      fetch-depth: 1
```